The plugin format that Claude for Government accepts is narrower than the one in the general plugins reference, so following only that reference can lead to a rejected upload. Everything in a package must be text in UTF-8, with the optional `icon.png` as the one exception. The accepted text formats are `.md`, `.txt`, `.json`, `.yaml`, `.yml` and `.csv`, alongside root files such as `LICENSE`. Any other file type is rejected wherever in the package it sits.